**Q: We're considering Invoices & Payments for GoHighLevel and may add other MakeBox plugins for GoHighLevel later. My understanding is that we wouldn't need a separate plan for each. Is that correct?**

Yes, that matches what the plugin's listing in the Claude plugin marketplace says: "One MakeBox plan covers all the tools and all MakeBox plugins for GoHighLevel." The plan therefore spans two things. It covers the MakeBox tools for GoHighLevel, which the listing counts at more than 700 actions, and it covers every MakeBox plugin for GoHighLevel, Invoices & Payments for GoHighLevel among them. By that statement, a second MakeBox plugin for GoHighLevel falls under the same plan.